**Two back-to-back request bodies differ in dozens of places. A plain JSON diff is useless. What matters for thinking blocks?**

Use `shared/preserved-thinking-migration/prefix_diff.py`, which ships with the Claude API skill's `/claude-api preserved-thinking-migration` workflow. On models with preserved thinking, such as Claude Haiku 5.5, each `thinking` block's `signature` records the `system` prompt, the set of `tools` and every earlier message, and the API requires a match on replay. The script restricts its comparison of consecutive requests to those checked parts and names each difference in the API's own vocabulary. It is Python 3 with no dependencies and needs no credentials. Prefix its path with the skill's base directory and run it from your project directory so that relative capture paths resolve there.